**Reading a Claude reply in Rust: three fields to know**

A call to `client.messages().create(...)` in the Claude API Rust SDK (the `anthropic` crate, in beta, so a minor release can change its interface) returns a message. Three of its fields answer three separate questions.

*Why did generation end?* `message.stop_reason` is an `Option<StopReason>`, and it deserves a look before any text is used. `StopReason::Refusal` marks a request that the model declined, and `message.stop_details` holds the details. `StopReason::MaxTokens` marks a reply that ran into the output limit, and the remedy is a larger `max_tokens`.

*What came back?* `message.content` is a sequence of blocks. A `ContentBlock::Thinking` block exposes its content as `block.thinking`, and a `ContentBlock::Text` block exposes it as `block.text`. The API can add variants, so every match on a block needs a `_ => {}` arm, even when the program handles all the kinds that it expects.

*Was the prompt cache used?* `message.usage.cache_read_input_tokens` reports how many input tokens the request read from the cache.

```rust
use anthropic::types::messages::{ContentBlock, StopReason};

match message.stop_reason {
    Some(StopReason::Refusal) => eprintln!("Declined: {:?}", message.stop_details),
    Some(StopReason::MaxTokens) => eprintln!("Truncated: raise max_tokens"),
    _ => {
        for block in &message.content {
            match block {
                ContentBlock::Thinking(block) => println!("[thinking] {}", block.thinking),
                ContentBlock::Text(block) => println!("{}", block.text),
                _ => {}
            }
        }
    }
}
println!("Cached input: {:?}", message.usage.cache_read_input_tokens);
```

A program that wants only the answer can replace the inner loop with `message.text()`. The loop is needed when thinking and text are shown separately.